**Narrowing a deletion allowlist to one caller**

For a Claude-based farm-equipment troubleshooting assistant, a dealer network keeps a list of who may erase conversation files from its bucket. The draft lists every Anthropic role matching `anthropic-storage-broker-*`, which is too broad.

The bucket is a customer-held Amazon S3 bucket under Enterprise Frontier Safeguards (EFS) on Claude Platform. Anthropic names each session's job in a source identity, and removing transcripts uses `anthropic-efs-transcripts-removal`. That identity gets `s3:ListBucketVersions` for the prefix `transcripts/*` and `s3:DeleteObjectVersion` on the objects there.

A Deny statement in the transcripts role's trust policy limits who can claim it:

```yaml
- Sid: OnlyNamedRolesMayRemove
  Effect: Deny
  Principal: {"AWS": "*"}
  Action: sts:AssumeRole
  Condition:
    ArnNotEquals:
      aws:PrincipalArn: ["arn:aws:iam::804820989669:role/anthropic-storage-broker-transcripts"]
    StringEquals:
      sts:SourceIdentity: anthropic-efs-transcripts-removal
```

The list's entry for that identity shrinks to this single ARN.